`usage.iterations` is where a Claude API response itemizes the tokens of a server-side step that ran during the request, with compaction as one example of such a step. When a response carries this field, the way to account for the request's tokens is to sum the iterations. Reading the top-level usage counts alone is not the right method for these requests. The field matters when building a cost profile from logged `response.usage` data.